Before a pitch or an investment-committee meeting, a team can have its own thesis challenged by Claude. In this exercise Claude takes the opposing side and argues the bear case against the position the team holds. According to Anthropic's guide "The AI investment firm," Claude can do so by following a red-team skill.